The share link of a Claude Code cloud or Remote Control session is the one you get from **Share**, and it may differ from the address shown in your browser. A **Public** link, the option on Max, Ultra, and Pro plans, also changes when you stop sharing and then share again. When recipients can't open what you sent, copy the current link from **Share** and send it.